**Q: Does the list of model constants in Claude for Foundation Models refresh from the API at runtime whenever Anthropic launches something?**

No, the constants are compiled into the Swift package (beta), and a new Claude model receives its `ClaudeModel` constant in a package release. To see which ones your copy has, inspect `ClaudeModel` in Xcode. If the ID you need is missing, construct the value yourself and state its capabilities explicitly:

```swift
let model = ClaudeModel(
  id: "claude-experimental-x",
  capabilities: .init(samplingParams: false, effortLevels: [.low, .high])
)
ClaudeLanguageModel(name: model, auth: auth)
```

The `auth` value is your credential. Declare what the model really accepts: the package picks request fields from these capabilities, and sending a field that a model rejects is a hard error.